`thinking.types.between_tools` is a capability that the Claude Models API lists in each model's `capabilities` object. It says whether the model accepts the setting that turns off up-front thinking:

```
thinking: {type: "between_tools"}
```

When the model rejects `"between_tools"` with a 400 error, `supported` is `false`. A value of `true` still leaves room for rejection on other grounds. One such ground is an effort level that the model doesn't allow in combination with `"between_tools"`.